Whether the work is just for you, for a particular group, or for the whole team, Slack has a matching place to do it with Claude. One-on-one work fits a DM with Claude, work for a specific group fits a private channel, and work anyone on the team can see fits a public channel. Claude Tag, which makes Claude a workspace member, supports all three.